A recipe website has a large archive of old posts that need dietary tags and cuisine labels. The developer's script loops through them with one ordinary request per post to Claude Haiku 5.5, paying full price although no reader is waiting on any single result.

The Batch API, also called the Message Batches API, lowers that bill. For Claude Haiku 5.5, batch requests get a 50% discount, and it covers input tokens and output tokens alike.

Her prompts are well under 100,000 tokens, where the base prices are $0.10 per million input tokens and $0.50 per million output tokens. Halving those gives $0.05 and $0.25. To get the discount, she submits the tagging requests for `claude-haiku-5-5` through the Batch API in place of the synchronous Messages API.